Submitting a bug report from the Claude Code VS Code extension on a third-party provider, or with no Anthropic credentials, still produces something useful even though nothing goes to Anthropic. Starting with Claude Code v2.1.284, the submission is kept on your own machine as an archive, and known API key and token patterns are redacted from it. To find the file afterward, look in the folder `~/.claude/feedback-bundles/`.